**Troubleshooting: a local Claude Cowork project is missing from the projects list**

**Symptom.** A classic Cowork project that you created from a folder on your computer no longer appears in its original local form in Claude Desktop.

**Cause 1: it moved to your Claude account.** Claude Desktop moves folder-based projects into your account automatically, and the original local project then drops out of the list. Look for a project with the same name, since each one keeps its name. The move happens on Pro, Max, and Ultra plans. Team and Enterprise users get it only once Chat and Cowork unified is on for them.

On those two plans, Chat and Cowork unified is also the condition for the new Claude experience, which combines chat and Cowork and is available on Pro, Max, and Ultra plans too. You can recognize it by a message box with no "Chat" and "Cowork" options, and some project steps may look different there.

After a move, these items are in your account:

- The name, description, and instructions, including any Google Drive links. If the project was linked to a project in Claude, check that project, because the description and instructions go into it instead.
- A copy of the project's memory, provided memory is on for your account.

The folders and files remain on your computer, with nothing uploaded or deleted. Earlier sessions on this computer are still listed under the project in Claude Desktop.

**Cause 2: it was archived.** Archiving a Cowork project removes its metadata from the UI, but the metadata isn't removed locally. Related files and folders stored on your computer are not affected.